Entities, knowledge, metrics, synonym sets and tables each appear in the name of both a listing tool and a retrieval tool in one Claude marketplace plugin. The pairs are `list_domain_entities` and `get_domain_entity`, `list_domain_knowledge` and `get_domain_knowledge`, `list_domain_metrics` and `get_domain_metric`, `list_domain_synonym_sets` and `get_domain_synonym_set`, and `list_domain_tables` and `get_domain_table_descriptions`. Two more listing tools, `list_domain_relationships` and `list_domains_v2`, complete the group. The plugin offering them is WisdomAI.